**Worked example: trialing Claude Code against the Code Modernization Playbook's criteria**

Suppose a team maintains a legacy application and wants to try Claude Code on it, using criteria from Anthropic's Code Modernization Playbook. Some of its developers work in Visual Studio Code, others in a JetBrains IDE (integrated development environment), and one in Neovim.

**Step 1: Check the editors.** The playbook lists Visual Studio Code, JetBrains IDEs and Neovim among the popular development environments that Claude Code integrates with. All three of the team's editors are on that list.

**Step 2: Test codebase awareness.** The team picks a task that touches several files and gives the tool little preparation. The playbook's standard is that an effective agentic coding tool understands and navigates a complex codebase without extensive manual setup. It should automatically understand project structures, dependencies and architectural patterns, so the team checks whether the resulting changes are consistent across the codebase.

**Step 3: Ask about impact.** Before accepting an edit, the team asks what else it would affect. According to the playbook, advanced tools like Claude Code can trace execution paths through multiple files and frameworks, understand how changes propagate through systems, and identify potential impacts before they become problems.

**Step 4: Look past the editor.** The playbook says integration reaches beyond development tools to the entire software delivery lifecycle. The team therefore reviews how the tool would connect with its project management system, testing platform and monitoring system. The playbook's stated aim for these connections is that AI assistance enhances existing workflows rather than disrupting them.